"There's no gear on my screen," Devon tells a classmate in their nursing program. The classmate had said to look for a little cog to find the paid plan, but the corner of Devon's app shows only the letters "DK."

Those letters are the right thing to tap. In the Claude app for iOS, Settings is reached by opening the side menu and tapping the control at the bottom left. That control may look like a gear icon, or it may show the user's own initials or photo, so two people comparing phones can see different things in the same spot. Once Devon taps the initials, Settings opens. To sign up for Claude Pro from there, Devon taps "Upgrade" on the "Get more Claude" card, chooses "Get Pro plan," and follows the payment instructions for the in-app purchase.